Two applications can both feel slow on the Claude API for unrelated reasons: one waits on tools between model calls, while the other waits on long thinking. The same fix won't serve both, and a fix that suits one shape of wait still comes with conditions under which it should be skipped or watched. Matching each shape to its own levers is the core of latency optimization. A third application, whose results no one is waiting for, needs no latency work, and belongs with Batch Processing and the `cost-optimize` workflow for cutting cost.